The Claude Security connector is an MCP connector that gives Claude and Claude Code access to your Claude Security data. With it, they can list and read your projects and findings, and they can resolve or reopen a finding when you ask. Findings are the vulnerabilities reported by Claude Security scans, and the product is available in beta on Enterprise plans.